**Three audiences in the entry, and only one is checked**

At a drone-surveying firm, the single sign-on settings of the self-hosted Claude Managed Agents server list three values under `audiences`, added in the order that projects needed them. Before opening browser access to the team, the administrator asks which of the three the web page will go by.

The server's console signs people in through an existing identity provider application: the one registered to let developers log in from a terminal. When it checks a token, the console compares it against the first entry of `audiences` in the issuer entry, and the later entries don't count for that check. So the administrator finds the audience that belongs to the terminal-login application and moves it to the top of the list. Having it present in second or third position isn't enough for the console.